The U and V planes of a YUV420 frame are each a quarter the size of the Y plane, so a converter fills them with fewer samples. The Send Raw Video example in the partner-built Zoom plugin (Windows Video SDK skill, anthropics/knowledge-work-plugins) skips the color calculation unless both coordinates are even, and halves `x`, `y` and `width` to find the slot. Y is still written for all pixels. This logic sits inside `RGBToYUV420`:

```cpp
if (y % 2 == 0 && x % 2 == 0) {
    int uvIndex = (y / 2) * (width / 2) + (x / 2);
    // U and V are computed here and stored at uvIndex
}
```